An IT administrator manages Windows workstations that have neither Git Bash nor `pwsh` on PATH. He keeps a separate copy of `powershell.exe` in a tools folder listed early on PATH. After an update, Claude Code starts faster on these machines but no longer picks his copy.

Both effects come from one change in Claude Code 2.1.327 (November 17, 2026). On Windows with no Git Bash and no `pwsh` on PATH, that release shortened start-up by checking PowerShell's standard install locations at once. As a result, the `powershell.exe` in System32 wins over one that sits earlier on PATH.

The order of PATH therefore no longer decides between his copy and the System32 one on such machines. The change was described for this specific setup: Windows, no Git Bash, and no `pwsh` on PATH.